A new hire at a flashcard company is asked to try account creation through the company's Claude connector but finds nothing to click in the Claude Console. For sign-up from your connector (Signing in with Claude, beta), the connector belongs under **Connectors** on the OAuth app's **Settings** tab, with a **Test sign-in** button. It can be missing, or lack that button, for these reasons:

- The Claude account doesn't hold both roles: Admin in the Console organization, and a role that manages the listing. On a Team or Enterprise plan, use an Owner or Primary owner; the claude.ai Admin role can't manage listings.
- The listing isn't published, isn't **Verified**, or has more than one server address.
- The listing's **Authentication requirement** isn't **Always required**.
- The connector displays a form in Claude before it connects.